A developer building a travel-booking assistant on Claude Managed Agents keeps typed models for every session event. For declined turns, she has been guessing the structure from a couple of logged payloads, and she wants a definition to check her types against.

The API reference has two entries for this under `beta/sessions/events`. One is `beta_managed_agents_session_refusal`, and the other is `beta_managed_agents_session_refusal_stop_details`. Together they define the shapes for a refusal, which is a safety classifier declining a request, in a Claude Managed Agents session.

Logged samples are a weak basis here, because a refused turn may show `refusal` in `stop_reason.type` alone or in `stop_details.type` alone, and a few payloads might cover just one case. She should look up both names on `beta/sessions/events`, model her `session.status_idle` handling on them, and make `stop_details` nullable, since it is `null` whenever a turn wasn't refused.